**Decision guide: keep a Linked billing customer on the deprecated scope, or move them?**

In Linked billing, a Claude Platform OAuth beta on the Claude API, customers link your OAuth app to their own Claude organization, which then pays for their Claude usage in your product. Suppose a customer approved nothing but the deprecated `org:billing_attribution` scope. You have two options.

**Leave the customer as they are** if billing as the operator service account, your back end's identity for the app, is enough. It's the only route available, since this approval gave the customer no token of their own. Billing stops if the connection ends, and it also stops if you turn off operator-only authentication.

**Move the customer to their own tokens** if you want to bill with a customer's access token, or if you plan to turn off operator-only authentication. That change lets only customers' own access tokens bill, so finish the move before making it.

The move has a part for you and a part for the customer. Your part happens in the Claude Console: on the app's **Permissions** tab, enable `billing:attribution` in the **Billing** group along with **Offline access**, then check that a default workspace is set for the app.

The Console settings alone don't give the customer tokens. A new approval is required, this time asking for `billing:attribution offline_access`. Send the customer through the approval that they completed when they first linked, keep their existing user profile, and skip any unlinking first.